Who decides whether an agent's tool call runs? In the Claude Managed Agents beta the answer can be nobody, you, or the server. Calls that run unchecked are under the `always_allow` permission policy. Calls held one by one for your approval are under `always_ask`. When the server makes the determination, and can permit the call, refuse it, or put the question to you, the policy in effect is `auto`.